A `memory_store` in the Claude API beta on Amazon Bedrock is a named container that holds agent memories for Managed Agents. A session gets access to a store when the store is attached through the session's `resources[]` list. The value that identifies the store for that attachment is its `id`, a unique string beginning with `memstore_` that comes back when the store is created.